Getting an image or a document into a request on Claude Models on Google Cloud (Google managed) can't rely on a link to the content or on an uploaded file reference. Both routes appear on the offering's list of features that aren't supported, in the input sources category. The link route is known as a URL source, and the uploaded file route is the Files API.